PR Steward, the Claude Code agent for GitHub pull requests you open, has defaults for failing and flaky checks. For a failing check, it fixes the problem and pushes when the failure is in code that the pull request touches. For a flaky check, it re-runs a failed job once, when the job failed before any test ran or passed earlier on the same commit. These defaults apply when you give no instructions, and they describe what PR Steward aims to do.